**`client.Beta.Models.Get` and `client.Beta.Models.List`**

`client.Beta.Models` in Anthropic's Go SDK has two beta methods. `Get` takes a model ID and a query of type `anthropic.BetaModelGetParams`, calls GET /v1/models/{model_id}, and returns `*anthropic.BetaModelInfo`. `List` takes `anthropic.BetaModelListParams`, calls GET /v1/models, and returns `*pagination.Page[anthropic.BetaModelInfo]`. Each method also takes a context as its first argument and returns an error as its second value.

```go
// query:  anthropic.BetaModelGetParams
// params: anthropic.BetaModelListParams
info, err := client.Beta.Models.Get(ctx, modelID, query)
page, err := client.Beta.Models.List(ctx, params)
```